**Is there any corner of Claude Managed Agents that is HIPAA eligible? Maybe environments, since those can point at my own machines?**

There isn't one. Claude Managed Agents, a beta feature, is not eligible for HIPAA, and that status applies to all of its sub-features. Self-hosted sandboxes are one of those sub-features, so a `self_hosted` environment, where a worker process on your infrastructure executes the tool calls, is covered by the same rule.

The ineligibility applies to these endpoints:

- `/v1/agents`
- `/v1/sessions`
- `/v1/environments`

Pointing an environment at your own machines changes where tools execute. Claude still runs on Anthropic's side, and tool inputs and outputs still flow to Managed Agents there so that the model can receive results and determine its next step.